Check 0 of the `modernize-preflight` command, in the code-modernization plugin for Claude Code, asks the human exactly five questions whose answers are not in the code:

1. Scope: is this the complete system or a slice, what outside depends on it, and is breaking those consumers acceptable?
2. Can this environment restore, build and run the tests, and roughly how long does CI take?
3. Is there bespoke build infrastructure, such as an internal package feed, code generator or build wrapper?
4. Has anyone tried modernizing it before, and what went wrong?
5. Is anything off limits to change?

Claude may add no further questions.